**An empty frame where the seating chart should be**

Priya builds software for event planners. Her MCP App, served by a remote MCP server, is meant to show her company's seating-chart website inside Claude. The view, which is one rendered instance of the app's UI, opens fine, but the `<iframe>` that should hold the website stays empty. She has been changing settings at random and reloading.

The faster route is the browser's developer console. When a view opens without its embedded site, Priya opens the console on the Claude page and matches the message there to its cause. If she tests in a Claude app instead of a browser, she opens the console from the developer tools. The messages worth looking for name `frame-src`, `frame-ancestors`, `X-Frame-Options` or `frameDomains`, and each one points to a different problem.